A developer of an elevator-inspection scheduler in C# is designing the configuration class that decides how the program signs in to the Claude API, and needs to know how many choices to model.

The C# `Anthropic` SDK v13, which uses API version `2026-10-21`, gives three: `ApiKey`, `AuthToken`, or `ClientOptions.Credentials`. A client holds exactly one credential from that set, because an API key and an authentication token now share the `Authorization` header. In v12 a client with both a key and a token sent each in its own header.

So the configuration should be a single choice and not a group of independent fields. Setting a second credential throws an `ArgumentException`, though `null` doesn't count.

```csharp
AnthropicClient client = new() { AuthToken = token };
```